**Decision Guide: Is `zoom-mcp` the Right Skill?**

In the partner-built Zoom plugin for Claude, `zoom-mcp` is the skill for Zoom MCP, where MCP (Model Context Protocol) lets AI agents discover and invoke tools. Its counterpart is `zoom-rest-api`, the skill for Zoom's REST API. The questions below follow the plugin's "APIs vs MCP Routing" guide.

**What is being built?** The guide's MCP fit checklist recommends `zoom-mcp` for anyone who is:

- building custom tools for AI models;
- creating data integration services for AI assistants;
- developing specialized assistants that need tool discovery;
- extending AI capabilities with external services via MCP;
- building enterprise AI solutions that need interoperable agent tooling.

**What is the primary requirement?** AI interaction, dynamic tool discovery, AI Companion workflows and external AI interoperability all lead to `zoom-mcp` in the guide's decision matrix. The note attached to that row is that the agent selects tools contextually through MCP.

**Is the work deterministic backend automation?** If so, MCP alone is the wrong route, according to the guide's guardrails. Zoom APIs are described as best for deterministic system integrations, whereas Zoom MCP is best for AI-driven workflows built on tools.

**Does an AI agent need to discover tools?** Then REST alone is ruled out by the mirror-image guardrail.

**Are both kinds of work present?** When a system requires deterministic backend operations as well as AI-driven interactions, the guide prefers hybrid routing. It regards the two surfaces as complementary and advises using both in enterprise AI systems that call for a stable automation core and an adaptive AI layer.